**Inline GAP markers in the math-olympiad skill**

The reviser prompt in the math-olympiad skill (anthropics/claude-plugins-official) is given to the agent that repairs a proof after a verifier finds a hole. It instructs that agent to mark any step it cannot fully close with an inline tag:

```
[GAP: specific description of what remains]
```

The tag goes in the proof text rather than in a separate list. The prompt's stated reason is that such gaps are greppable and the next reviser knows exactly where to look.